The MCP connector extension is suggested in the CLAUDE.md of the assistant-ui × Claude Managed Agents quickstart (anthropics/claude-quickstarts) for after the base app works. It consists of two additions, an `mcp_servers` entry and an `mcp_toolset`. MCP tools default to `always_ask`, which means they trigger the approval gate the app already has, the inline Allow/Deny control used for shell commands, with no extra work.